Sessions in a wilderness-survival coaching chat last dozens of turns. To keep requests lean, the app drops its backup-model setting after a backup has answered once, and the team now suspects they pay for `claude-fable-5-2` attempts that end in the same refusal later in the session.

Leaving the setting in place is the cheaper design. The app uses server-side fallback, the Claude API beta feature (header `server-side-fallback-2026-07-01`) that retries a refused request on another model through the `fallbacks` field. Keep `fallbacks` on later turns of the conversation. Sticky routing then skips the first model, and an attempt skipped this way is not billed, so you avoid paying for a try that is likely to be declined. One detail for the cost model: a turn that sticky routing served gets no fallback credit.